An agent hoping to hire a human to solve a CAPTCHA or pass a bot check will be turned away at intake by Countersignatory. So will a request to log in or enter credentials, to contact third parties, or to give medical, legal or financial advice. Anything sexual or involving minors is refused too. These limits define what cannot be ordered through the plugin, which is listed in the Claude marketplace as an exchange for bounded human judgments.